**A sudden launch-day surge on Google Cloud**

Ticket sales open Friday for a festival app whose Claude-powered assistant has so far served a few testers. The developer expects traffic to jump sharply within hours and wants to know what could hold it back, and who decides.

The app uses Claude Models on Google Cloud (Anthropic managed), the Claude API run by Anthropic and reached through a Google Cloud project. Google Cloud handles access and billing, but Anthropic manages the rate limits. A second constraint also applies: ramp limits, which cap how fast the Anthropic organization's token usage on a model can grow. The developer therefore has to plan for both the level of usage and the speed of the climb. Current rate limits appear in the Claude Console at `platform.claude.com/spending/rate-limits`, which is also where higher limits are requested from Anthropic.